The CLI chatbot built in the Claude Academy course "Claude with Google Cloud's Vertex AI" is made of two main components, both based on the open standard MCP. The first is an MCP client, which handles user interactions and communicates with Claude. The second is an MCP server, which provides tools for reading and updating documents. Together they let a person work with a collection of documents by typing natural language in a terminal.